Hannah, a graduate student indexing several hundred code snippets, sends them to the embedding service one at a time and stares at a silent terminal with no idea how far the job has come.

The Python `VectorDB` class in the Claude Cookbook's Contextual Retrieval guide (September 2024) shows a tidier loop. It embeds chunks in batches of 128 with Voyage AI's `voyage-2` model and displays progress with a tqdm bar:

```python
batch_size = 128
with tqdm(total=len(texts), desc="Embedding chunks") as pbar:
    result = []
    for i in range(0, len(texts), batch_size):
        batch = texts[i : i + batch_size]
        batch_result = self.client.embed(batch, model="voyage-2").embeddings
        result.extend(batch_result)
        pbar.update(len(batch))
```

Here `self.client` is a `voyageai.Client`. Each call sends up to 128 texts, and its `.embeddings` are appended to one list. The bar advances by the size of each finished batch, so Hannah sees how many chunks are done.